`providers` on a Terraform `module` block passes an aliased Anthropic provider block into the module, so the module works as that Claude API identity. An individual resource makes the same choice with `provider` instead.

```hcl
module "research" {
  source    = "./modules/research"
  providers = { anthropic = anthropic.research }
}
```

The `managed-agents/multiple-identities` example in the `anthropics/terraform-provider-anthropic` repository shows the complete pattern, including a module that is used twice.